Ahead of conference season, a field events coordinator finds herself answering the same preparation requests from sales reps over and over. Anthropic's Partner Marketing team took a self-serve route to event preparation. In its January 26, 2026 article on how its marketers build with Claude, Anthropic reported that Partner Marketing built self-serve event enablement for Sales. According to Anthropic, this reduced time spent on trade show prep by 40%. The result appeared among examples showing that growth marketer Austin Lau was not the only person in Anthropic's marketing organization building with Claude, and the 40% figure is the company's own report.